**Writing a script to ingest the CSVs from the Claude for Government tenant Analytics page. What encoding should I set?**

Set it to expect UTF-8 with a byte order mark. That applies to the files that you get from **Download CSV** on the **Analytics** page (beta) in the tenant admin portal, such as **Totals**, **By organization**, and **This table**.

A byte order mark is a marker at the very start of a file, ahead of its text. Choose the option in your CSV reader that handles UTF-8 with that mark, so the script doesn't treat it as part of the file's first value.